A botanical garden has digitized decades of handwritten specimen cards and wants Claude to write a tidy catalog entry for each one. The developer copied a loop from the garden's visitor chatbot, so every entry trickles into a terminal that nobody is watching.

That loop uses streaming, which delivers a Messages API response incrementally through server-sent events. It suits the chatbot, where a visitor is waiting for words to appear. The catalog job has no such reader, and what matters is getting through a very large number of requests.

Batch processing on Claude Platform is the alternative for this case. It processes large volumes of requests asynchronously and is meant for work where real-time responses are not needed. The garden can keep streaming for the chatbot and move the specimen cards to batch processing.